**`issuer`, `authorizationUrl` and `tokenUrl` in `inferenceVertexWorkforceOidc`**

`issuer` is the attribute of `inferenceVertexWorkforceOidc` that names an HTTPS issuer with OIDC discovery, for Workforce Identity sign-in in Claude Desktop on 3P with Google Cloud's Agent Platform (formerly Vertex AI). Enter the provider's discovery URL without `/.well-known/openid-configuration`. Add a trailing slash if the `issuer` value in the discovery document ends with one. As an alternative, set `authorizationUrl` and `tokenUrl` together; these HTTPS endpoints are used when no issuer is set.